Sunita runs RHEL on her research group's shared workstation and wants Claude Code managed alongside the other system packages. She is also wary of accepting any key prompt without knowing what it should say.

Claude Code offers a signed dnf repository for Fedora and RHEL. She creates the repository file for the `stable` channel and installs:

```bash
sudo tee /etc/yum.repos.d/claude-code.repo <<'EOF'
[claude-code]
name=Claude Code
baseurl=https://downloads.claude.ai/claude-code/rpm/stable
enabled=1
gpgcheck=1
gpgkey=https://downloads.claude.ai/keys/claude-code.asc
EOF
sudo dnf install claude-code
```

For the `latest` channel, she would set `baseurl=https://downloads.claude.ai/claude-code/rpm/latest` instead.

On the first install, dnf downloads the signing key and asks her to confirm its fingerprint. Before accepting, Sunita verifies that it matches `31DD DE24 DDFA B679 F42D 7BD2 BAA9 29FF 1A7E CACE`. Later updates come from `sudo dnf upgrade claude-code`, because a dnf installation does not auto-update through Claude Code.